Lena has inherited a half-finished Windows video app for an architecture firm's client reviews. She cannot tell which object leads to the feature she needs, and she would like a short check to run before she starts debugging.

The video-sdk/windows skill in the partner-built Zoom plugin includes a document for each need. Its Singleton Hierarchy document, `concepts/singleton-hierarchy.md`, is a 5-level deep navigation map showing how to reach every feature of the Zoom Video SDK for Windows, and the skill ranks it among its most critical documents. It is where the quick reference sends the question "How do I navigate to [controller]?" The map supports the first step of the skill's 3-step pattern, getting a singleton such as the SDK, a helper, the session or a user. For the check, `RUNBOOK.md` holds a 5-minute preflight and debugging checklist.